A recipe assistant sends a large house style guide that rarely changes, followed by a short-lived kitchen conversation. The developer wants the guide remembered across longer gaps and the chat kept only briefly, and wonders whether that takes separate calls.

One Claude Messages API request can do both. Prompt caching stores the prompt up to each `cache_control` marker, called a breakpoint, and a request may combine 1-hour and 5-minute breakpoints. There is one ordering constraint: entries with the longer TTL (time to live) must appear before those with the shorter one, so every 1-hour entry precedes any 5-minute entry. The style guide goes first with this marker:

```json
"cache_control": {"type": "ephemeral", "ttl": "1h"}
```

A later conversation block then carries the 5-minute default:

```json
"cache_control": {"type": "ephemeral"}
```